A studio runs an interactive fiction game on Claude Fable 5 and rereads a large world bible on every turn. The lead developer compares input and output prices with Claude Fable 5.1, sees no difference, and assumes a switch would not change the rates. One rate does change.

On the Claude API, Claude Fable 5.1, Claude Mythos 5.1, Claude Fable 5 and Claude Mythos 5 share four prices per million tokens (MTok): $10 base input, $12.50 for writes to the 5-minute prompt cache, $20 for writes to the 1-hour prompt cache, and $50 output. Cache hits, meaning reads of a stored prompt prefix, cost $0.25 / MTok on the two 5.1 models and $1 / MTok on Fable 5 and Mythos 5. Reading the cached world bible on Fable 5.1 costs a quarter as much per token. The Mythos models have limited availability.